Whenever a setting on a marketplace key needs tightening, the owner of a repricing agent archives the stored key, registers it again and starts a fresh session. Today's change is small: stop filling the key into request payloads, keep filling it into headers.

None of that rebuilding is needed on Claude Managed Agents. A vault's `environment_variable` credential can have its `injection_location`, the choice of header or body substitution, updated in place. On update the fields merge individually, so only the one that changes has to be sent:

```json
{"injection_location": {"body": false}}
```

Body substitution turns off and `header` keeps its current value. This differs from creation, where an omitted field in the object defaults to `false`. The repricing session can keep running, as the update takes effect on its next operation. If `header` were already off, this update would disable both locations and return 400.